**The skill in my Claude plugin has `description: Expense helper`. I figured that line was just a label for humans. Does the wording matter?**

It matters a lot, because Claude reads the `description` in the `SKILL.md` frontmatter to decide when to load the skill. A two-word label tells Claude little about when the skill applies.

Write the description as the situations a user would be in. State the task, then name what the person might mention or ask for:

```markdown
---
name: file-expense
description: File an expense report. Use when the user mentions a receipt, reimbursement, or expense, or asks to submit spending for approval.
---
```

This version lists concrete triggers (a receipt, a reimbursement, a request to submit spending for approval) that Claude can compare with what the user is saying.